**Python `logging` in an MCP server**

The standard `logging` module lets a Python Model Context Protocol (MCP) server write log messages to stderr. Import `MCPServer` from `mcp.server`, create a logger with `logging.getLogger(__name__)`, and call `logger.info` inside an async function decorated with `@mcp.tool()`. On the stdio transport the host application captures stderr automatically, and logs should not go to stdout.

```python
import logging

from mcp.server import MCPServer

logger = logging.getLogger(__name__)

mcp = MCPServer("reports")


@mcp.tool()
async def fetch_report(report_id: str) -> str:
    """Fetch a report by id."""
    logger.info("Fetching report %s", report_id)
    return f"Report {report_id} is ready."
```